After months of meetings, the new office manager of a landscaping company has pages of loose notes about how the business works. Few of them say who is responsible for a point, what supports it, or when it started to apply. She wants something colleagues can use again.

`business-context-intake` is the skill that fits. It belongs to Business Context Skills - Automations.app, a plugin with 12 business context skills in the Claude marketplace. The listing says that the skill turns business notes into clear, reusable context records.

Those records come with five elements: facts, evidence, scope, owner and effective dates. The gaps in her notes line up with three of them, since owner covers who is responsible, evidence covers what supports a point, and effective dates cover when it applies. The plugin's page has an "Add to Claude" link for getting it.